**Plugin `bin/` executables and multi-line deep links in Claude Code 2.1.91**

The `bin/` directory of a Claude Code plugin can hold executables as of version 2.1.91, and those executables can be invoked as bare commands from the Bash tool. The `claude-cli://open?q=` deep link also changed in that release: it supports multi-line prompts, because encoded newlines written as `%0A` are no longer rejected.